`/call-prep` is a skill included in the Sales plugin for Claude Cowork. It prepares a seller for a sales call by supplying three things: context on the account, research on the attendees, and a suggested agenda. It sits in the plugin alongside `/account-research`, which researches a company or person. Where an admin manages plugins, the Sales plugin may not be available yet.